Fifteen calendar days is the outer limit for a sponsor to tell FDA and every participating investigator about potential serious risks, and the notice should go out as soon as possible. The count starts when the sponsor determines that the information qualifies for reporting, and the information may come from clinical trials or any other source. The FDA clinical protocol template in Anthropic's clinical-trial-protocol skill cites 21 CFR 312.32(c)(1) for this deadline, which is met by filing an Investigational New Drug (IND) safety report.